**We want near-instant memory sharing between self-hosted Managed Agents sessions. Can I set the worker to sync every second? And is the number in seconds?**

One second is below the floor. The memory sync interval on the Claude Managed Agents `EnvironmentWorker` has a 5 s minimum and a 15 s default. The unit changes with the SDK:

| SDK | Option | Unit |
|---|---|---|
| Python | `memory_sync_interval` | seconds |
| TypeScript | `memorySyncIntervalMs` | milliseconds |
| Go | `MemorySyncInterval` | duration |

The fastest setting is therefore `memory_sync_interval=5`, `memorySyncIntervalMs: 5_000` or `MemorySyncInterval: 5 * time.Second`. Going shorter than the default narrows the stale window, the time during which the local copy and the store can differ, but costs more memory-store requests. One session's write reaches another running self-hosted session only after both have synced.